A survey-analytics firm tags open-ended answers in bulk with Claude's Batch API. After a run, a staff member assigned to review requests finds nothing readable for the job and asks the developer what went wrong.

Nothing broke. The workspace uses Enterprise Frontier Safeguards (EFS), the beta Zero Data Retention (ZDR) offering, and for organizations that can use the Batch API in an EFS workspace, two limits apply. First, batches aren't eligible for ZDR: Anthropic stores a batch's prompts and responses outside the customer's bucket for up to 29 days. Second, the customer's team can't review batch requests, because batches have no Transcript, which is the readable copy of a prompt and response.

If those limits don't suit the firm, it can send each tagging request individually through the Messages API, which EFS covers.